**Headers of the Get artifact metadata endpoint**

`anthropic-version` and `x-api-key` are the two headers listed for the Claude API compliance endpoint `GET /v1/compliance/apps/artifacts/{artifact_version_id}`. `anthropic-version` is a string, for example `2026-10-21`. `x-api-key` is also a string, but it is optional. The request below sends no `x-api-key` and passes its key as a Bearer token:

```bash
curl https://api.anthropic.com/v1/compliance/apps/artifacts/$ARTIFACT_VERSION_ID \
    -H 'anthropic-version: 2026-10-21' \
    -H "Authorization: Bearer $ANTHROPIC_COMPLIANCE_API_KEY"
```